**`access_denied` from an empty organization list**

`access_denied` is returned in Claude Platform OAuth linked billing (beta) when the approval page has no organization to offer and the person clicks the button that returns to the app. The page has nothing to offer when:

- the person has neither the Admin nor the Billing role in any Claude organization
- the app is live and the person's only organization owns it
- their only organizations are of a kind that can't link
- the user profile the app sent is linked to an organization they can't approve for

The last case might produce `user_profile_already_linked` instead.